Connectors in the Claude apps, the links between Claude and outside services, began showing up in conversations differently with Anthropic's April 23, 2026 expansion. Anthropic said Claude now suggests the right app for what the user is doing, for example finding a reservation, adding to a grocery cart or identifying a flight. The suggestion works from what the user has told Claude: their preferences, their context and the conversation itself.